What counts as top-level security for AI agents is expected to shift downward over time: today's Advanced tier should become Enterprise standard, and today's Enterprise tier should become the entry-level Foundation. Anthropic makes this forecast in "Zero Trust for AI Agents," calling the field a fast-moving space. Anthropic also notes there that the described capabilities all exist already while their tooling and adoption are still maturing, and that the countermeasures rely on infrastructure and services around the agentic deployment.